Wei looks after the website for a family jewellery business. He believes the photo gallery is awkward on phones and wants to rearrange it, but his aunt, who owns the shop, will agree only if the change can be measured.

The WiX Stores Sales & CRO - Automations.app plugin in the Claude marketplace includes a skill for this, `wix-stores-cro-experiments`. CRO means conversion rate optimization. The skill creates a measurable conversion experiment around an observed Wix Stores product page, gallery, offer or signup. Its description lists three uses: Wix Stores change plans, analytics guardrails and mobile merchandising. Wei's case fits on two counts, since a gallery is one of the four things an experiment can be built around and mobile merchandising is one of the stated uses. A measurable experiment is what his aunt asked for.